**The Netlify Plugin in the Claude Marketplace**

The Claude marketplace carries a plugin named Netlify, found at claude.com/marketplace/plugins/netlify. Its one-line summary reads: "Create, deploy, manage, and secure websites on Netlify." Those four verbs mark out the plugin's territory. It covers bringing a new site into existence, putting it live, looking after it once it runs, and protecting it. The listing page offers an "Add to Claude" option.

The longer description on the listing makes a broad claim about reach. It says that users will be able to control all aspects of their site, and it illustrates the range with three examples: creating secrets, enforcing access controls, and aggregating form submissions. These examples are presented as points along a span ("from ... to ... to"), not as a complete inventory of what the plugin does.

The description closes by framing the plugin as a bridge between Netlify and an AI agent. In the listing's own words, it offers "The full power of the Netlify platform available from your AI agent." That statement is the listing's characterization of the plugin.

Taken together, the listing presents the Netlify plugin as a way to handle a Netlify website's creation, deployment, ongoing management and security through an AI agent, with secrets, access controls and form data named as specific things a user can work with.